Priya leads a team of eight developers at a logistics startup. Some of them use Claude, others use Claude Code, and a few rely on different AI assistants. Each assistant knows only what its own user told it, so the same decisions get explained again and again. She wants every tool on the team to draw on the same knowledge.

KoalaFix addresses this case. It is a connector listed in the Claude marketplace that provides one shared memory for a software team using more than one AI tool. Its listing describes it as "One memory for every AI tool on your team." It is built for software teams of 3 to 15 people, so Priya's group of eight falls inside the intended size. The listing offers an "Add to Claude" link, and questions go to support@koalafix.com.